# How to give a Claude agent a sense of elapsed time

Claude models on the Claude API, such as Opus 5.5, Sonnet 5.5 and Haiku 5.5, have no clock of their own and can't innately tell one second from ten minutes. When an agent task has a deadline, your code has to supply the time.

**Step 1: write the clock into the conversation.** Before each request, append the elapsed time against the limit, such as `elapsed 12s / 60s`, to the end of the newest user message. The model paces its work to that limit and usually finishes well before it. This Python helper puts the clock inside the last `tool_result` block if the message ends with one, and adds a text block otherwise:

```python
TIME_LIMIT = 60

def add_clock(message, seconds):
    clock, last = f"elapsed {seconds:.0f}s / {TIME_LIMIT}s", message["content"][-1]
    if last["type"] == "tool_result":
        last["content"] += f"\n\n{clock}"
    else:
        message["content"].append({"type": "text", "text": clock})

task_start = time.perf_counter()
while True:
    add_clock(history[-1], time.perf_counter() - task_start)  # the newest message only
    ...
```

**Step 2: leave old clocks alone.** Only `history[-1]` changes. Each earlier clock stays where it was written, so the prefix stored by prompt caching still matches on the next request.

**Step 3: back the clock with a timeout.** The clock is a signal, meaning a count the model can see and pace itself to. The model may not respect it, so define a timeout in your own code as well. A timeout is a stop, which is a limit enforced from outside the model.

**Step 4: size the stops and plan for them.** Set the timeout, along with any turn cap or `max_tokens` value, above what healthy tasks need, so that only runaway tasks hit them. Then decide what the user sees when one fires, such as a partial answer, a retry, or a handoff.